Because its account is years old, a genealogy research service assumes it will get warnings instead of errors when it upgrades to Claude Mythos 5.2. Its assistant shortens old archive lookups in earlier turns before resending the chat.

That shortening edits the history, and the preserved-thinking check requires a replayed `thinking` block to match the `system` prompt, `tools` and messages that came before it. On Claude Fable 5.2, Claude Mythos 5.2 and the 5.6 models, the check is enforced for every account. These models have no record-only mode in which a failed block is merely reported. On Claude Mythos 5.1 the check is enforced by default.

Under enforcement, a mismatched block produces a 400 error by default. The service should stop rewriting those lookups and keep its history append-only before upgrading. Dropping the thinking instead is opt-in and silently loses that reasoning.